**Q: How many HVGs for cross-system integration, and which batch key?**

The sysVI workflow in the scvi-tools skill of Anthropic's bio-research plugin selects 4,000 highly variable genes (HVGs), with a code comment giving the reason: "More genes for cross-system". The batch key is `"system"`, the column recording each dataset's technology, so the system is considered during selection. The call uses the `seurat_v3` flavor on the raw counts stored in the `counts` layer. Before subsetting to the chosen genes, the workflow suggests an optional check that the HVGs are expressed in both systems, for instance in both the 10x and the Smart-seq2 data.

```python
sc.pp.highly_variable_genes(
    adata,
    n_top_genes=4000,
    flavor="seurat_v3",
    batch_key="system",
    layer="counts"
)

adata = adata[:, adata.var["highly_variable"]].copy()
```

Here `sc` is scanpy, imported with `import scanpy as sc`.